# Worked example: pricing a product comparison job

A shopping site runs a nightly job on the Claude API with Claude Opus 5.6, whose base input rate is $4 per million tokens (MTok). The job uses the web search tool to find retailers and the web fetch tool to read their pages. One night's activity:

- 200 searches succeed, returning anywhere from a couple of results to many.
- 12 more searches fail with an error.
- 50 average webpages of 10 kB each are fetched.
- 4 large pages of 100 kB each are fetched.

**Search fee.** Web search costs $10 USD per 1,000 searches, or one cent each. A search is one use no matter how many results it returns, and failed searches are not billed. The fee is 200 × $0.01 = $2.00.

**Fetch fee.** There is none, because web fetch carries no charge beyond standard tokens.

**Fetched content.** A 10 kB page is roughly 2,500 tokens and a 100 kB page roughly 25,000.

| Content | Tokens | Cost at $4 / MTok |
| --- | --- | --- |
| 50 average pages | ~125,000 | ~$0.50 |
| 4 large pages | ~100,000 | ~$0.40 |

**Search content.** The results themselves are billed at standard token rates. Suppose that they come to 300,000 input tokens on first reading, which is $1.20.

The subtotal is about $4.10, before prompts, tool definitions and output tokens. It is also a floor for the search portion: results count as input tokens as Claude continues searching in the same turn, and again in any later turn of the conversation.

Each response reports its tool counts in `usage.server_tool_use.web_search_requests` and `usage.server_tool_use.web_fetch_requests`.